# Worked example: reading a List Session Resources response

Suppose you called the Claude API's beta List Session Resources endpoint for a Managed Agents session and received this 200 response:

```json
{
  "data": [
    {
      "id": "sesrsc_011CZkZBJq5dWxk9fVLNcPht",
      "created_at": "2026-03-15T10:00:00Z",
      "file_id": "file_011CNha8iCJcU1wXNR6q4V8w",
      "mount_path": "/uploads/receipt.pdf",
      "type": "file",
      "updated_at": "2026-03-15T10:00:00Z"
    },
    {
      "id": "sesrsc_011CZkZCKr6eXym1gWMPdQiu",
      "created_at": "2026-03-15T10:00:00Z",
      "mount_path": "/workspace/example-repo",
      "type": "github_repository",
      "updated_at": "2026-03-15T10:00:00Z",
      "url": "https://github.com/example-org/example-repo",
      "checkout": {
        "name": "main",
        "type": "branch"
      }
    }
  ],
  "next_page": "page_MjAyNS0wNS0xNFQwMDowMDowMFo="
}
```

Begin at the top level. `data` is an array of `BetaManagedAgentsSessionResource` objects sorted by `created_at`, and `next_page`, an optional string or null, is a string here.

Next, note what the two entries share. Each has an `id` that starts with `sesrsc_`, a `type`, a `mount_path`, and the timestamps `created_at` and `updated_at`. A file and a GitHub repository sit together in one array.

The first entry is a `file`. It holds two different identifiers: the resource's own `id`, and a `file_id` whose value is `file_011CNha8iCJcU1wXNR6q4V8w`. Its mount path is `/uploads/receipt.pdf`.

The second entry is a `github_repository`. In place of a `file_id` it has a `url`, `https://github.com/example-org/example-repo`, and its mount path is `/workspace/example-repo`. Its `checkout` object names the branch `main`.

One detail is easy to misread. The key `type` occurs at two levels in the repository entry: the outer one is the resource type, `github_repository`, and the one nested inside `checkout` has the value `branch`.